**Q: Only Anthropic can run a Claude Code plugin marketplace, correct?**

That isn't the case. According to Anthropic's October 9, 2025 announcement, anyone can build and host Claude Code plugins and create a plugin marketplace. A marketplace is a curated collection where other developers can discover and install plugins, which are bundles of slash commands, subagents, MCP (Model Context Protocol) servers, and hooks. Anthropic names three ways to use a marketplace: sharing plugins with the community, distributing approved plugins across an organization, and building on existing solutions for common development challenges.